**Can I make a retired plugin disappear from my users' Claude Code installs?**

We're dropping a plugin from our internal marketplace. Is there a switch that also takes it off people's laptops once I delete its entry?

**Answer:** Yes. Set the top-level boolean `forceRemoveDeletedPlugins` to `true` in your `marketplace.json`. With it on, a plugin that you remove from the `plugins` array is uninstalled on users' machines. The behavior has exceptions, so don't count on every copy being removed in every case.

```json
{
  "name": "my-marketplace",
  "owner": { "name": "Platform Team" },
  "forceRemoveDeletedPlugins": true,
  "plugins": []
}
```

The key sits beside `name`, `owner`, and `plugins`, not inside an individual plugin entry.